Two teams at a travel company want Claude to read hotel pages from links that customers send. One calls the Messages API from Python, and the other builds on Managed Agents. Both need the web fetch tool, which retrieves webpages and PDFs, but they turn it on differently.

With the Messages API, the developer adds a `web_fetch` tool to the request's `tools` array:

```python
client = anthropic.Anthropic()

response = client.messages.create(
    model="claude-opus-5-6",
    max_tokens=4096,
    messages=[
        {
            "role": "user",
            "content": "Fetch the content at https://example.com/hotel and list the amenities.",
        }
    ],
    tools=[{"type": "web_fetch_20260318", "name": "web_fetch"}],
)
```

The Managed Agents team has nothing to add, because web fetch is on by default in the agent toolset. There it comes without `max_uses`, `citations` or `cache_control`, so a design that depends on any of those three settings cannot get them from that toolset.